A marketer who wants to review campaign results, understand an audience and prepare the next campaign by typing ordinary sentences can do all three from Claude. The Claude marketplace plugin that offers this is Campaign Monitor, named after the marketing platform it connects to, which handles creating, sending and measuring campaigns. These abilities become available once the connection is set up.